# The `anthropic_organization_user` Data Source

The Anthropic Terraform provider manages an Anthropic organization and Claude Managed Agents resources as code. It is in public beta, so later development may bring breaking changes that require configuration updates. Its only official source address is `anthropics/anthropic`, and `terraform init` installs it from the Terraform Registry for any configuration that uses that address.

In Terraform, a data source reads information instead of creating it. The provider's `anthropic_organization_user` data source reads information about a User in an Anthropic organization. Its schema divides into arguments that a configuration may set and attributes that a configuration can only read.

## Optional arguments

Two arguments exist, and both are optional. The first, `user_id`, is a String that holds the ID of the User. The second, `find_one_by`, has the type Attributes and holds a nested set of filters.

## Read-only attributes

Five attributes describe the User, and all of them are Strings.

| Attribute | Meaning |
|---|---|
| `added_at` | When the User joined the Organization |
| `email` | Email of the User |
| `id` | ID of the User |
| `name` | Name of the User |
| `role` | Organization role of the User |

The join time in `added_at` is written as an RFC 3339 datetime string. The User's ID appears twice in the schema under different names: `user_id` is the optional argument, and `id` is the read-only attribute.